**Worked example: planning client-matter reporting with Claude Enterprise project tags**

Consider a firm on Claude Enterprise whose finance team tracks costs by client-matter number. The firm wants its Claude spend reported the same way. Project tags, announced in beta on November 6, 2026, were built for this case: they let Claude Enterprise report spend against codes that a finance team already uses, whether a client-matter number or a charge code. The firm works through three questions.

*Is the feature available to us?* At announcement, project tags were already on for eligible organizations. Anthropic said some organizations were left out at that point, among them those with data stored outside the US, zero or minimal data retention, customer-managed keys, or a HIPAA configuration. None of these applies to the firm in this example, and it finds the feature on.

*Who does the setup?* The work splits between two roles. Creating the tag falls to an Owner and happens in Organization settings. Setting the value is open to anyone who can edit the project, so the people running each matter's project enter its client-matter number themselves.

*What will the report miss?* Some staff at the firm use Claude in Slack and Claude in Chrome, and one developer uses the Claude API and Claude Code on the web. All four are among the products that project tags do not cover. The firm tells its finance team that spend on those products will not be grouped under any client-matter number.